**What does deleting a Managed Agents environment return?**

I'm writing a cleanup script for test environments, and my HTTP helper treats anything other than 200 as a failure. What call do I make, and which status should I expect?

**Answer:** Expect 204, so your helper needs adjusting. In Claude Managed Agents (beta), an environment is a reusable configuration template for session containers, and you remove one by its ID:

```
DELETE /v1/environments/{id}
```

The Claude API answers this request with status 204, and your script should count that as success. Deletion is a separate operation from archiving, which uses `POST /v1/environments/{id}/archive` and makes the environment read-only.